**Printing "group → role names" on the new API version**

*Claude Enterprise admin here. My report takes each RBAC group's `roles`, then shows each role's `name`. What do I read on `2026-10-21`?*

Both fields have successors. For RBAC (role-based access control) groups, read `role_ids` where you read `roles`; this holds for create, list, retrieve and update responses. For RBAC roles, read `display_name` where you read `name`, in list and retrieve responses.

On API version `2026-10-21` the old fields are simply absent and no error reports it, so a report left unchanged won't be warned. Newer Anthropic SDK and `ant` CLI releases send that version by default. In Python spelling, the SDK accessors are `client.beta.organization.rbac_groups` and `client.beta.organization.rbac_roles`.